**Questions and answers: what an `anthropic_access` event means on Claude Platform**

*What produces these events?*

Access Transparency produces them. It is the Claude Platform feature that gives your organization a record each time someone at Anthropic views your data, and the record takes the form of an `anthropic_access` event.

*Who at Anthropic could be behind such an event?*

A small, specialized team of approved reviewers looks at what Anthropic's automated safety monitoring finds in prompts and responses. That process is Anthropic Human Review. No other team reviews those findings, and the reviewers can access a workspace's data only while Anthropic Human Review is on for it. Every view is logged as an `anthropic_access` event, provided that Access Transparency covers the access.

*We never enabled Anthropic Human Review. Can it still be active?*

Yes. A new workspace that uses Anthropic-managed storage starts with Anthropic Human Review on.

*Does each automated misuse check appear as an event?*

No. The monitoring systems run without human involvement, so nobody sees your content during the check, and no `anthropic_access` event results from it. The check applies to every workspace with Anthropic-managed storage or Enterprise Frontier Safeguards (EFS, the option for bringing your own storage and doing your own review). Workspaces on Legacy Zero Data Retention (ZDR) are outside it.

*Is the event history a complete account of all our data?*

It is not. Some of an organization's data falls outside what Access Transparency covers, so read the events as a record of covered access only.